`python -m pytest e2e-tests/ -v` runs all the end-to-end tests of the Claude Agent SDK for Python, found in the `e2e-tests/` directory of anthropics/claude-agent-sdk-python. Appending `-m e2e` limits the run to tests that carry the e2e marker. One test can be run alone by giving its file path and its name, joined by `::`.

```bash
python -m pytest e2e-tests/ -v
python -m pytest e2e-tests/ -v -m e2e
python -m pytest e2e-tests/test_mcp_calculator.py::test_basic_addition -v
```